Three checks can spare a Claude Enterprise MCP tunnel install the credentials work after a wrong ID has been edited. Does the correct tunnel's page hold this install's connect token? Does it show the install's certificate authority (CA) fingerprint, unrevoked? Is it true that setup never passed using a setup token from a different tunnel? With a yes to every one, the operator moves on to **Deploy the correct value**. An install where just the domain was wrong goes there without these checks. Release 3.0.0 is the floor for research preview tunnels.